**How hard to push the eval runner**

As hard as the rate limit allows, with one proviso. Iterating on a Claude-powered app against a fixed eval is paced by the duration of each pass, so high concurrency pays off directly. The risk appears when quota is shared: another party's burst arrives, a runner at maximum concurrency retries in a tight loop, and cases end up scored as zero. The safeguard that must exist before concurrency is maxed out is retry backoff with jitter.